**A renamed field that stops calls from arriving**

Lena's team writes `contentType` everywhere, so she renamed `mimeType` in her photo-archive connector's file schema. Now calls from Claude that include a file never reach her MCP server.

With the experimental MCP extension `io.modelcontextprotocol/files`, the object marked with `x-mcp-file` (a file argument, which takes a user's file) has a fixed shape. If its `properties` or `required` change, Claude might not recognize the argument. Calls that set it then don't reach the server, or they don't declare `upload`. Lena should copy these as they are:

```json
"properties": {
  "id": { "type": "string", "minLength": 1, "maxLength": 128 },
  "name": { "type": "string" },
  "mimeType": { "type": "string" },
  "size": { "type": "integer", "minimum": 0 },
  "digest": {
    "type": "object",
    "properties": {
      "algorithm": { "const": "sha-256" },
      "value": { "type": "string" }
    },
    "required": ["algorithm", "value"]
  }
},
"required": ["id", "mimeType", "size"]
```

Adding `digest` to the outer `required` is allowed when her server verifies the digest. File transfers reach only connectors added from the Connectors Directory whose server serves MCP revision 2026-07-28.